"Read the README from the anthropics/anthropic-sdk-python repository" identifies a document without giving its URL. Claude's fetching tool can only retrieve URLs that have already appeared in the conversation, and earlier search results count as an allowed place for a URL to appear. When a Claude API request to a model such as `claude-opus-5-6` enables both tools, Claude therefore finds the page by searching and then retrieves what it found. The lookup step is done by the web search tool, and the retrieval step by the web fetch tool.